**Q: For a test suite I need to fake a raw Claude API stream containing one short text answer. What sequence should my mock server emit?**

A simple text response streamed as Server-Sent Events (SSE) over raw HTTP uses six event types, in this order:

1. `message_start`, once at the beginning, with message metadata
2. `content_block_start`, when the text block opens
3. `content_block_delta`, for each token or chunk of text
4. `content_block_stop`, when the block finishes
5. `message_delta`, with `stop_reason` and usage
6. `message_stop`, once at the end

Note the placement of `message_delta` in your fixture. It follows `content_block_stop` and comes before `message_stop`, so the content block is already closed by the time the stop reason and usage arrive.